# Code review: a shared `code-reviewer` subagent for Claude Code

The pull request adds this project-level subagent file:

```yaml
---
name: code-reviewer
description: Review code changes with automatic linting
memory: user
hooks:
  PreToolUse:
    - matcher: "Bash"
      hooks:
        - type: command
          command: "./scripts/validate-command.sh"
  PostToolUse:
    - matcher: "Edit|Write"
      hooks:
        - type: command
          command: "./scripts/run-linter.sh"
---

You are a code reviewer.
```

**On `memory: user`: change requested.** The description of the pull request says the team should share what this reviewer learns. Use `memory: project`, the recommended default scope, because it makes the knowledge shareable via version control. The field takes effect only while auto memory is on.

**On the prompt body: change requested.** Nothing here mentions memory. Add instructions so that the subagent proactively maintains its knowledge base, for example telling it to update its agent memory with concise notes on the team's preferences, project constraints, and the reasons behind key decisions.

**On the hooks: approved.** One frontmatter block can combine several hooks. `PreToolUse` fires before a tool is used, so `validate-command.sh` checks Bash commands ahead of execution. `PostToolUse` fires after a tool is used, so `run-linter.sh` lints following an Edit or Write. Both events match on tool name.

**Optional.** If something should run when the reviewer finishes, the third common event is `Stop`. It takes no matcher input and becomes `SubagentStop` at runtime.

**For the setup notes.** Because this subagent is project-level, its hooks run only after the workspace trust dialog is accepted for the folder containing the file. That step doesn't apply to subagents in `~/.claude/agents/` or definitions passed with `--agents`.